Three recent tool interactions may be too few for an agent that compares its last five file reads. Three is what the Claude API retains by default once tool result clearing runs, since it works from the oldest tool use/result pairs forward and spares the newest. To retain five, set `keep` to `{"type": "tool_uses", "value": 5}` on the `clear_tool_uses_20250919` strategy. The strategy is part of context editing, a beta feature enabled by the `context-management-2025-06-27` header.